Someone who wants Claude to handle their tasks, lay out a plan for the day, and accumulate important context about their work over time can find a plugin for that purpose in the Claude marketplace. It stays in sync with three kinds of outside tools, namely calendar, email, and chat. The plugin's name is Productivity.